TrialCore is the clinical trial collection, or Core, inside the Amass Connector, a life sciences connector for Claude. The connector's listing says TrialCore holds 1.2M+ clinical trials taken from ClinicalTrials.gov and from international registries such as ChiCTR, CTRI, EU-CTR, JPRN, IRCT and more. The trials are linked to drugs, diseases, publications and regulatory outcomes.